`files-api-2025-04-14` names the beta version of the Claude Files API, which has since left beta and works with no beta header. The value still functions: a request sending `anthropic-beta: files-api-2025-04-14` succeeds and receives the beta response shapes. Taking the header off a request moves it to the current shapes. Migration is optional, so an existing integration continues working until you decide to change it.